# Worked Example: Preparing for a Fact-Heavy Professor

Suppose a law student has a case assigned for tomorrow and runs the cold-call-prep skill from the Law Student plugin in Anthropic's anthropics/claude-for-legal repository. She pastes in her casebook pages.

**Loading context.** The skill has Claude read `~/.claude/plugins/config/claude-for-legal/law-student/CLAUDE.md`, which holds her current classes, her professors and her learning style. Claude pairs this with the material she provided. Casebook pages are one accepted form, and a case name, case text or reading list would also count.

**Identifying the reading.** In Step 1, Claude settles the case name and citation and the class or subject area. It finds the professor in her class list, because tone and focus differ by professor. It also places the case in the syllabus by asking whether it opens the topic, narrows an earlier case or serves as a counterexample.

**Weighting the questions.** Her notes describe this professor as fact-heavy and Socratic, "Paper Chase style." For that profile the skill says to weight Facts plus Holding. A hypo-heavy professor, one who leans on hypotheticals, would have shifted the emphasis to Application/Hypo questions, and a policy-heavy professor to Policy/Theory.

**The questions that get emphasis.** The facts-level warm-ups come from prompts like these:

- "Who are the parties? What happened? Procedural posture?"
- "What did the trial court do? The appellate court below?"
- "Why is this in the casebook? What subject is it illustrating?"

The holding and rule prompts follow:

- "What's the holding? One sentence."
- "What's the rule that comes out of this case — the portable takeaway?"
- "How would you phrase the rule if it were in your outline?"